**Worked example: giving an application access to Claude Models on Google Cloud (Anthropic managed)**

A backend service runs as the service account `my-app@my-project-id.iam.gserviceaccount.com`. It needs to count tokens, send messages, upload files, and submit batches to Claude Models on Google Cloud (Anthropic managed), the Anthropic-run Claude API reached through a Google Cloud project.

The first question is which role covers that work. All four activities belong to `roles/claude.user` (Claude User), which adds creating and changing workspace resources to the read permissions of `roles/claude.viewer`. The same role would also cover skills and Claude Managed Agents resources if the service used them later. The binding goes on the project, using the gcloud CLI:

```bash
gcloud projects add-iam-policy-binding my-project-id \
  --member="serviceAccount:my-app@my-project-id.iam.gserviceaccount.com" \
  --role="roles/claude.user"
```

The team then wonders whether someone must click through a Google consent screen on behalf of the service. No one has to. Google may show such a screen when a person opens the Claude Console, but it applies to the Claude Console alone. API and SDK calls from the team's own code are outside it.

While working with the project's IAM policy, the team should keep a second identity in mind. Enabling `claude.googleapis.com`, the service that serves the API, created a service agent for the project, and that agent has its own role grants. The team did not add them by hand, yet they have to stay. If they are removed, Claude Models on Google Cloud (Anthropic managed) stops working in that project, and the application's correct `roles/claude.user` binding does not change that.